**I bumped a version in `gradle/libs.versions.toml` in anthropic-sdk-java and now the build fails. Why would a version change break it?**

Dependency locking is the likely cause. In the anthropics/anthropic-sdk-java repository every module, and `buildSrc` as well, pins its resolved dependency graph to a `gradle.lockfile` that is checked in. Locking runs in strict mode, so the build fails whenever a configuration is resolved without matching lock state. Bumping a version in `gradle/libs.versions.toml` is one of the two examples that CONTRIBUTING.md gives for this failure, and adding a dependency is the other. Regenerating the lockfiles with `./scripts/lock` is the step to take after changing dependencies.